Suppose an integration stores a file ID from the Claude Compliance API, the file is saved again, and a later request with the stored ID returns 404. The file can still be there, because an ID that predates the last save usually stops resolving. Likewise, a project can answer 404 while it and its files may exist, since the API leaves some such projects unreturned. Both behaviors belong to the new projects experience.